A wind-farm operator is assembling a blade-inspection crew from technicians who already use Claude Enterprise. The developer holds a list of their user IDs and wants one Python run to set up the team and put everybody in it.

Two Admin API calls do this: create a group, then add each person using the new group's `id`.

```python
client = anthropic.Anthropic()

technicians = ["user_01AbCdEfGhIjKlMnOpQrSt"]

group = client.beta.organization.rbac_groups.create(name="Blade Inspection")

for user_id in technicians:
    client.beta.organization.rbac_groups.members.add(group.id, user_id=user_id)
```

The loop is needed because a new group starts with no members. Both `create` and `members.add` require an Enterprise Admin API key with the `write:rbac_groups` scope. Every technician must already belong to one of the enterprise's organizations, and an add for anybody else returns 404. Groups are a Claude Enterprise feature and are not available to Claude Console organizations.